**Q: When Claude Code runs commands in its sandbox, is there a setting that keeps them away from my credential files and the secrets in my environment variables?**

There is. Claude Code 2.1.187 (June 23, 2026) added the `sandbox.credentials` setting, which blocks sandboxed commands from reading two kinds of things: credential files and secret environment variables. One setting covers both the on-disk and the environment side of your question.

Pay attention to its scope. The setting belongs to the `sandbox` group and is described as applying to sandboxed commands, so those are the commands that it restricts. You need version 2.1.187 or later to use it, and `claude --version` prints the version you have installed.